The core principles of `/plugin-dev:create-plugin`, a guided command for creating Claude Code plugins, tell Claude which aids to rely on. It should load plugin-dev skills such as plugin-structure, hook-development and agent-development with the Skill tool when they are needed. For AI-assisted development it should use the agent-creator, plugin-validator and skill-reviewer agents. Three further principles cover working habits: apply patterns from plugin-dev's own implementation, follow progressive disclosure by creating lean skills with references and examples, and track progress throughout all phases with TodoWrite.